Testing a GitHub-hosted plugin marketplace from a shell takes a JSON body with `repository_url` and an optional `ref`, plus headers for content type, API version and authorization:

```bash
curl https://api.anthropic.com/v1/organizations/plugin_marketplaces/validate_repository -H 'Content-Type: application/json' -H 'anthropic-version: 2026-10-21' -H "Authorization: Bearer $ANTHROPIC_API_KEY" -d '{"repository_url": "https://github.com/example-org/example-marketplace", "ref": "main"}'
```

The command calls Validate Plugin Marketplace Repository in the Plugins API. `$ANTHROPIC_API_KEY` must hold a Claude Enterprise organization's Admin API key scoped `read:plugins` or `write:plugins`; organizations with HIPAA readiness enabled are excluded.